**I want to see which licenses apply to what's bundled in the self-hosted Claude Managed Agents images. Must I compile that list by hand?**

Both images already carry it. In `cma-dispatcher`, look in `/usr/share/doc/cma-dispatcher`: it has the license of the `sandboxes/` directory and, under `third_party/`, the license of every Go module compiled into the dispatcher binary.

In `cma-sandbox`, the file `/usr/share/doc/cma-sandbox/THIRD_PARTY_NOTICES` lists every Alpine package with its license and says where the source of the GPL and LGPL packages is. Two directories sit beside it: `licenses/` has the text of each license named, and `ant/` has the licenses of the `ant` CLI, Go and every module compiled into `ant`.